Showing how a rebalanced allocation would have performed over a past period is allowed; saying how that allocation is going to perform is not. The performance comparison is restricted to time that has already passed, and Claude is instructed to make no prediction from it. This "No forecasts" rule is one of the limits Anthropic wrote into portfolio-rebalance-review, a skill of the Claude for Financial Advisors plugin.